Letting the model decide how much thinking a request deserves, with effort steering the decision, is called adaptive thinking, and it is the mode listed for Claude Opus 4.7. A developer who calls `claude-opus-4-7` on the Claude API and leaves effort unset gets the default, `high`. The manual alternative, configured through `budget_tokens`, is known as extended thinking and belongs to earlier Claude models.